**What stays outside HIPAA coverage, even after acceptance**

When one organization accepts Anthropic's agreement for its HIPAA-ready services, a second organization gains no coverage from that acceptance. Within the accepting organization, features such as Cowork in the cloud and Claude Console are still excluded, as are beta features like Claude Docs, Claude Slides, Claude Design, and Claude in Office. Both the single-organization limit and these exclusions define the reach of Anthropic's Business Associate Agreement (BAA).